Before every board meeting, a food bank's operations manager builds a workbook that tracks donations across several tabs, then a presentation summarizing it. A volunteer developer wants to automate both, and the board expects its familiar layout and slide order.

Claude Opus 5 fits this office work. It generates and works with complex, multisheet spreadsheets containing non-trivial formulas, which covers the donation tabs and the totals that depend on them. It also produces well-structured slide decks.

The familiar layout has to come from the developer. When output must follow a specific style or template, the prompt to Claude Opus 5 should supply it. Here that means spelling out the sheet names and column order the board knows, and including the deck template with its sequence of slides and heading style, along with the month's figures.